To ask a follow-up question after a `claude-sonnet-5` executor has had access to a `claude-opus-5-6` advisor, a Python program extends its history and repeats the same request. Appending the whole assistant content preserves any `advisor_tool_result` blocks. The feature is the Claude API's beta advisor tool, declared with type `advisor_20260301` and enabled by the `advisor-tool-2026-03-01` beta.

```python
client = anthropic.Anthropic()
tools = [{"type": "advisor_20260301", "name": "advisor", "model": "claude-opus-5-6"}]
messages = []

for text in [
    "Build a concurrent worker pool in Go with graceful shutdown. Keep it brief.",
    "Now add a max-in-flight limit of 10.",
]:
    messages.append({"role": "user", "content": text})
    response = client.beta.messages.create(
        model="claude-sonnet-5",
        max_tokens=16000,
        betas=["advisor-tool-2026-03-01"],
        tools=tools,
        messages=messages,
    )
    messages.append({"role": "assistant", "content": response.content})
```